**Q: We already use Benchling and have a few internal MCP servers. Will those plug into Claude Science?**

Yes. Claude Science is MCP-native, so any MCP server connects, whether it fronts a data warehouse, an ELN, ticketing or an internal service. Benchling appears among its listed lab and partner tools, along with Modal, SandboxAQ, Revvity Signals, Boltz, Inductive Bio, Latch Bio, Synthesize Bio, Helix, 10x Genomics, Medidata and BioRender.

Anthropic's product guide lists a second group under scientific databases: Basecamp Research, Phylo, protocols.io, ToolUniverse, Open Targets, Wiley, Clarivate and Owkin.